**Q: I've sat through plenty of ad audits that ended as a pile of findings nobody acted on. Does the LinkedIn Ads Optimizer plugin for Claude help with the "so what do we do now" part?**

The LinkedIn Ads Optimizer – Automations.app plugin has a skill for that step, named `linkedin-ads-action-plan`. Its Claude marketplace description says it translates a LinkedIn Ads audit into "an evidence-ranked read-only action plan with practical tests, owners and expected checks." The plan is thus ranked by evidence, and it includes practical tests to run, owners, and the checks to expect. Being read-only, the skill produces a plan without carrying it out in Campaign Manager, in line with the listing's statement that the plugin makes no account writes, uploads or spend.